Before publishing a tutorial, a technical blogger has two worries. One paragraph repeats a statistic whose origin he never traced, and another paraphrases a vendor's API documentation from memory.

The Claude marketplace listing for the Parallel Search plugin names both jobs. In its words, the plugin can "Fact-check claims, find sources, and extract quotes from API docs." For the statistic, he would ask it to check the claim and locate where it came from. For the paraphrase, he would ask for the exact wording from the documentation.

The listing adds a fourth use: "Get deep research reports with citations to original sources." Should he want a fuller background report, Research requires signing in, and signed-in calls are billed at Parallel's API rates after any included usage.